**Q: One of our wallets has a group of maybe 30 sub-transactions in TRES Finance. My hunch is that's too small to bother with a rollup rule. Fair?**

Your hunch matches the guidance. The tres-rollup-rules skill in the TRES Finance plugin for Claude Code says that groups under about 50 sub-transactions are rarely worth a rule. A group here means the sub-transactions that share a wallet, asset key, platform and direction, which are the four fields a rollup rule is keyed on. The count comes from the skill's discovery query, which excludes sub-transactions already rolled up. The figure is approximate and the wording is "rarely", so 50 is a rule of thumb and not a hard limit.